Lucía maintains her firm's fork of Claude for Financial Advisors and is about to add lengthy notes on a vendor's system. She wants to know whether that text will come along every time any workflow starts.

It will not, provided it goes in `providers/`, the folder for material particular to one provider's system. Anthropic's contributing guide names three occasions on which a provider's files are read:

- when a skill reads that provider,
- when a skill shows a source that provider cited,
- when a skill shows what the provider offers once connected.

They are read at no other time. This sets them apart from `partials/`, the passages several skills share, which are attached where a `SKILL.md` names them. Nothing in `providers/` is attached when a skill loads.